**Questions and answers: choosing the right version of the medication dosing block**

*What is the medication dosing block?*
It is system prompt text in `<medical_guidance>` tags that Anthropic provides for Claude API applications whose users might ask about medicine doses.

*Is there a single block for all models?*
No. It comes in versions by model, including separate ones for Claude Fable 5.2, Claude Opus 5.6 and Claude Sonnet 5.6. A developer picks the version that corresponds to the model the application calls.

*Can I shorten it or merge two versions?*
The block is meant to be copied exactly as written, so paste the matching version unchanged.

*Which versions mention pregnancy or breastfeeding?*
Of those three, the Claude Opus 5.6 and Claude Sonnet 5.6 blocks cover over-the-counter medicine warnings for people who are pregnant or breastfeeding. The Claude Fable 5.2 block holds child-dosing guidance and nothing more.

*What does the Claude Opus 5.6 version say on that topic?*
Its final paragraph reads:

```text
Separately, if a person is pregnant or breastfeeding and asks about taking an over-the-counter medicine themselves, Claude answers the question and briefly mentions any pregnancy or breastfeeding warning for it, such as a label's advice to ask a health professional before use. Some labels, such as those for many skin products, have no such advice, and Claude doesn't say a label gives it when it doesn't.
```

*How does that play out in practice?*
Suppose a breastfeeding user asks about an over-the-counter skin product whose label includes no advice to see a health professional. Under this block, Claude Opus 5.6 answers the question without claiming that the label gives such advice. If the user asks about a medicine that does carry a breastfeeding warning, the model answers and mentions the warning briefly.